**Q: Our company got approved for Enterprise Frontier Safeguards, and we have several Claude organizations. Can they all start using it? And what if we want a brand-new organization for it?**

Company approval doesn't extend automatically to every organization. On Claude Platform, each one must be linked to your company in the Verification Portal before it can use Enterprise Frontier Safeguards (EFS, in beta). Linking isn't something you can reverse yourself, so choose the list beforehand.

If you pick a new organization during setup, the portal usually creates it at the point where you accept the EFS terms. That timing matters if you plan to skip the terms: leaving through **Finish without terms** or **Cancel** doesn't create a new organization.